Trail descriptions for a hiking guide are drafted by Claude Sonnet 5.6, which is supposed to check its route plan with Claude Opus 5.6. In one of the developer's workspaces the requests go through; in another, the identical request fails. The model pair is valid, so she looks elsewhere.

The cause is data retention. With the advisor tool (beta), an executor model consults an advisor model, and the advisor brings its own requirements. Claude Opus 5.6 is a Covered Model, one that requires 30-day data retention unless the organization qualifies to use Covered Models with zero data retention. The rule holds even when the model only advises, and a request fails if the organization or workspace doesn't meet it.

If the second workspace can't meet the requirement, she can name Claude Opus 5.5 (`claude-opus-5-5`) as the advisor; it isn't a Covered Model.